**Q: We're scripting promotions and offboarding for our Claude Console organization. Which Python calls change someone's organization role, and which take them out altogether?**

Both operations live under `client.organization.users` in the Python SDK's Claude Admin API. The `update` method takes the user ID and a `role`, while `remove` needs just the user ID:

```python
import anthropic

client = anthropic.Anthropic()

user = client.organization.users.update(
    "user_01WxYzAbCdEfGhJkMnPqRsTu", role="developer"
)
print(f"role: {user.role}")

removed_user = client.organization.users.remove("user_01WxYzAbCdEfGhJkMnPqRsTu")
print(f"id: {removed_user.id}")
```

The first call makes the member a `developer`, and the second removes the member from the organization. For Claude Console, set an `org:admin` access token in `ANTHROPIC_AUTH_TOKEN` and unset `ANTHROPIC_API_KEY` before running them.